TAM (total addressable market) sizing, account research and comp benchmarking are examples of large projects that Travis Bryant of Anthropic groups with work historically put off because no team had the hours. In his view they fit the same shape as his 4,000-account scoring run: let the job run through the night, then adjust the prompt in the morning if that proves necessary. His second recommendation to sales teams is to handle such projects as overnight Claude Cowork routines.